A research newsletter summarizes reports that organizations publish on their websites. The developer's script downloads every report and encodes it before asking Claude for a summary, steps that are unnecessary when the file already has a public address.

On the Claude API, a Messages API request can reference a hosted PDF by URL. The user message's `content` holds a `document` block whose `source` has type `url`, followed by a text block with the question. This Python SDK example uses `claude-opus-5-6`:

```python
import anthropic

client = anthropic.Anthropic()
message = client.messages.create(
    model="claude-opus-5-6",
    max_tokens=1024,
    messages=[
        {
            "role": "user",
            "content": [
                {
                    "type": "document",
                    "source": {
                        "type": "url",
                        "url": "https://assets.anthropic.com/m/1cd9d098ac3e6467/original/Claude-3-Model-Card-October-Addendum.pdf",
                    },
                },
                {"type": "text", "text": "What are the key findings in this document?"},
            ],
        }
    ],
)

print(message.content)
```

URL sources are unavailable on base64-only platforms such as Amazon Bedrock.